A license move from MIT to Apache 2.0 and a set of breaking changes unrelated to the API version both arrived in the Claude client releases of October 21, 2026. An upgrade therefore needs a review of the SDK's own changes, whichever API version your requests use. The releases in question are the client SDK and `ant` CLI versions that send API version `2026-10-21` by default, such as Python SDK 2.0.0 and TypeScript SDK 1.0.0.